Confirming that a new Claude Code plugin works means checking each kind of component. A user should see skills load on their triggers, find user-invoked skills listed in `/help` and running correctly, and watch agents trigger in suitable scenarios. Where the plugin has them, hooks should activate on events, Model Context Protocol (MCP) servers should connect, and settings files should work. These six checks form the Phase 7 verification checklist of `/plugin-dev:create-plugin`, a command in Anthropic's plugin-dev plugin.